A product manager for a video-editing app wants the agent that sorts incoming bug reports to finish with a detailed write-up, assuming it will label reports more accurately. The developer building it on the Claude API wants to know what that format costs.

Anthropic tested a small bug-triage agent on an earlier model under three final-answer instructions, three runs each, with the same model and tools. A one-line answer cost $0.49 USD per run. The original two-line answer cost $0.57 USD. A memo with six headed sections cost $1.40 USD. All three scored between 78% and 85% correct, within run-to-run noise of each other. In that test, format changed the price far more than the accuracy. The developer should write the final-answer instruction to request only what the team will read, such as one line, and check accuracy against the app's own labeled reports.